**My MacBook is a few years old and still on macOS 13. Could that be why Claude Code doesn't offer computer use in the terminal?**

Yes. In the Claude Code CLI, computer use requires macOS 14 or later, so on macOS 13 the built-in `computer-use` MCP server doesn't show up when you run `/mcp`. That server is what lets Claude launch apps, click, type and view your screen. Moving to macOS 14 or newer satisfies the operating system requirement, but the other conditions still apply: a plan that includes computer use, authentication through claude.ai, and an interactive session. Team and Enterprise users, for whom the feature is in public beta, also need Claude Code v2.1.336 or later and an Owner to turn it on.